**Decision guide: how closely should I check this AI output?**

Generative AI writes word by word according to what tends to follow what, a mechanism called Next Token Prediction. In the 4D framework used by Claude Academy, this mechanism is the foundation of Discernment: once you know that an output was generated, you know what kind of scrutiny to apply to it. Three questions, drawn from Claude Academy's AI Capabilities and Limitations course, help you set the level of checking.

**Where does the task fall on the continuum?** Any task can be placed somewhere between a well-worn path, where the patterns are familiar to the model, and novel territory. A task near the novel end, or on a sparsely covered subject, belongs to the limitation zone and calls for closer review.

**Does the task depend on separating "true" from "sounds true"?** If it does, it falls in the limitation zone too. A confident tone is not evidence here, because the process that produces fluent text also produces fabricated text.

**How specific are the claims?** Fabrication concentrates in precise details. Scan the output for these items:

- names
- dates
- statistics
- citations
- URLs
- quotes

The more precise a claim is, the more it warrants verification. An exact figure attributed to a named author needs more checking than a general description of a popular idea.

To apply the guide across your work, go through your task list and mark which tasks stay mostly on familiar patterns and which push into specifics that you will need to verify.